A skill pushed to GitHub while a Claude Managed Agents session is already running stays invisible to that session's agent. To use it, create another session that mounts the same repository, and the new skill is picked up there. The reason is that repository skill discovery (beta, Anthropic-hosted `anthropic_cloud` environments) scans the root `.claude/skills/` a single time, when the session begins, and keeps that result for the session.